Ingrid, a finance analyst at a brewery, has been asked to review the company's contracts with its distributors. She needs an overview of all of them and a closer look at a few, and she wonders which functions a Claude add-on offers for this.

Four tools in the Docusign plugin for Claude concern agreements:

```
getAllAgreements
getAgreementDetails
getAgreementFilterSkill
getEnvelopeVsAgreementSkill
```

The first two names mirror Ingrid's needs, one referring to all agreements and the other to an agreement's details. The last two end in "Skill": one mentions an agreement filter, and the other sets envelopes against agreements. The plugin's Claude marketplace listing also says that users can connect with their agreement data in natural language and surface insights like renewal dates and key obligations. Ingrid can find the plugin at claude.com/marketplace/plugins/docusign.